The most recently created items come first in every list of the Claude Tag API (beta, Claude Enterprise organizations only). The sort uses `created_at`, spelled `createdAt` in Java and PHP and `CreatedAt` in C# and Go, and it can't be changed. A page size of 20 applies unless the request asks for another number from 1 to 100. Asking for 0 or 101, for example, gets a `400`. The parameter that controls this size is `limit`.